Keep a limited-network Managed Agents environment closed down unless the work calls for more. Before loosening it, ask whether the job really has to reach particular hosts, use package managers or use MCP servers, and leave the matching option unset when the answer is no. In the Anthropic C# SDK, the three options for a `BetaLimitedNetworkParams` environment are named, in that order, `AllowedHosts`, `AllowPackageManagers` and `AllowMcpServers`.